A quiet screen can leave you unsure whether a Claude Managed Agents session is still running, has gone idle, or is holding for your approval. Those are the three states reported by the status bar in the terminal view of `ant beta:sessions connect`, a command that needs version 1.32.0 or later of the `ant` CLI. For recent activity, read the live conversation in the same view, where messages appear alongside tool calls and every call lists how long it took and how it turned out.